**Is `fallbacks` the name of a middleware in the Anthropic SDKs?**

*I keep seeing the word `fallbacks` next to talk of middleware for handling refusals, so I figured it's the thing I register in my Python client.*

Those are two separate pieces. In the Anthropic SDK examples for refusal fallback, `fallbacks` is the server-side parameter. Middleware registration belongs to the client-side examples, which also show fallback state.

To see each in Python, open the `examples/` directory at `https://github.com/anthropics/anthropic-sdk-python`. Look for `fallbacks` if you want the server-side param, and for the middleware registration if you want the client-side version. The TypeScript, Java, Go, Ruby, C# and PHP repositories include these examples as well, while the Rust repository does not.